A podcast producer's homemade recorder sometimes joins the same Zoom interview feed twice. She wants it to notice when it is already connected and leave the repeat alone.

For multiple connections to one Zoom RTMS stream, the troubleshooting guide in the partner-built Zoom Plugin for Claude (anthropics/knowledge-work-plugins) has the app track active sessions in a `Map` keyed by `payload.rtms_stream_id`:

```javascript
const activeSessions = new Map();

function handleRTMSStarted(payload) {
  const streamId = payload.rtms_stream_id;

  if (activeSessions.has(streamId)) {
    console.log('Already connected, ignoring duplicate');
    return;
  }

  activeSessions.set(streamId, Date.now());
  connectToRTMS(payload);
}

function handleRTMSStopped(payload) {
  activeSessions.delete(payload.rtms_stream_id);
}
```

When an RTMS started event arrives, a stream ID already in the map is ignored, and a new one is added before the app connects. When an RTMS stopped event arrives, the ID is deleted. The check matters because Zoom RTMS allows only 1 connection per stream, and a second one kicks out the first.